An elementary principal preparing a staff meeting wondered whether an AI tool could take real work off her teachers' plates, and she wanted evidence that other schools were already using one. Anthropic's ClassDojo case study gave her a figure. It states that ClassDojo, using Claude, helps teachers in 90% of US elementary schools save hours each week. The case study names three areas where that time is saved: instructional content, behavior management and administrative work. The principal kept the claim's limits in view when she wrote her notes. The 90% refers to US elementary schools, the savings are given as hours per week without an exact number, and the statement is the case study's own claim about ClassDojo's Claude-powered tools.